Jumping between sessions, and jumping between earlier prompts, can be done with commands that arrived in version 2.1.339 of the Claude Code extension for VS Code. These commands are examples of the features which that release added to the extension's redesigned chat panel and sessions list, a redesign called New Look.